# How to create Bedrock agents and sessions and exchange session events in Go

These steps use the beta `client.Beta.Bedrock` namespace of the Anthropic Go SDK. The code assumes that `client`, `ctx`, a `sessionID` string and the populated params values already exist.

**1. Create an agent.** Pass an `anthropic.BetaBedrockAgentNewParams` to `Agents.New`. The SDK issues POST /v1/agents and hands back a `*anthropic.BetaManagedAgentsBedrockAgent` plus an error.

```go
agent, err := client.Beta.Bedrock.Agents.New(ctx, agentParams)
```

**2. Create a session.** `Sessions.New` accepts `anthropic.BetaBedrockSessionNewParams` and calls POST /v1/sessions. To read the session later, call `Sessions.Get` with the session ID and an `anthropic.BetaBedrockSessionGetParams` query (GET /v1/sessions/{session_id}). To change it, call `Sessions.Update` with `anthropic.BetaBedrockSessionUpdateParams` (POST /v1/sessions/{session_id}). Each of the three gives you a `*anthropic.BetaManagedAgentsBedrockSession`.

```go
session, err := client.Beta.Bedrock.Sessions.New(ctx, sessionParams)
```

**3. Send events.** `Sessions.Events.Send` posts an `anthropic.BetaBedrockSessionEventSendParams` to /v1/sessions/{session_id}/events. Its result type is `*anthropic.BetaManagedAgentsSendBedrockSessionEvents`.

```go
sent, err := client.Beta.Bedrock.Sessions.Events.Send(ctx, sessionID, sendParams)
```

**4. Read events.** For pages of events, `Events.List` sends GET to the same path with `anthropic.BetaBedrockSessionEventListParams` and returns `*pagination.PageCursor[anthropic.BetaManagedAgentsBedrockSessionEventUnion]`. For a stream, `Events.StreamEvents` takes `anthropic.BetaBedrockSessionEventStreamParams` and opens GET /v1/sessions/{session_id}/events/stream.

```go
page, err := client.Beta.Bedrock.Sessions.Events.List(ctx, sessionID, listParams)
stream := client.Beta.Bedrock.Sessions.Events.StreamEvents(ctx, sessionID, streamParams)
```

The last line assigns one variable. `StreamEvents` returns only `*ssestream.Stream[anthropic.BetaManagedAgentsStreamBedrockSessionEventsUnion]` and has no separate `error` value, unlike every other call shown here.